Anthropic's financial services plugins are an open-source set of plugins for Cowork, the mode reached through the Cowork tab of the Claude Desktop app. Adding them gives Cowork specialized capabilities for financial services workflows, including financial modeling, equity research, investment banking, and private equity. They are not limited to Cowork: the same plugins also work in Claude Code. A qualified professional should always review AI-generated financial analysis before it is used in decision-making.